**Rerunning the `.deb` install command for offline Claude Desktop**

The install command for the offline `.deb` of Claude Desktop on third-party (3P) on Ubuntu has to be run again if it gets interrupted. From the folder that holds the file, the usual command is:

```bash
sudo apt install ./claude-desktop-offline.deb
```

Rerun it promptly. As long as the interrupted install is left unfinished, `apt` installs nothing else on the device, and that includes Ubuntu's security updates.